**Q: HubSpot deals and tickets: what do I get by default, and what has to be asked for?**

Without `properties=`, deals return `hs_object_id`, `createdate`, `hs_lastmodifieddate`, `dealname`, `amount`, `closedate`, `pipeline` and `dealstage`. Tickets return `hs_object_id`, `createdate`, `hs_lastmodifieddate`, `subject`, `content`, `hs_pipeline`, `hs_pipeline_stage` and `hs_ticket_priority`. These lists come from the hubspot-api skill's endpoint reference in Anthropic's claude-tag-plugins repository. Other properties must be requested by name, including `hubspot_owner_id` on either type, a deal's `hs_is_closed_won` and a ticket's `closed_date`. The reference advises always passing `properties=` explicitly.

```
GET /crm/v3/objects/deals?properties=dealname,hubspot_owner_id,hs_is_closed_won
GET /crm/v3/objects/tickets?properties=subject,hubspot_owner_id,closed_date
```